Restoring a vintage motorcycle takes months, and a hobbyist's workshop assistant has piled up a very long conversation. The developer wants to shrink the early turns about sourcing parts while Claude holds on to its reasoning about this week's carburetor problem.

On-demand compaction on the Claude API fits. The API writes the summary and returns it as a compaction block. This matters on models with preserved thinking, such as Claude Sonnet 5.5, where a summary written by the app's own code makes the remaining turns' thinking invalid.

Request the compaction, put the returned block at the start of `messages`, and remove the messages it summarizes. The recent turns follow it, sent back exactly, thinking included. On-demand compaction has its own conditions for kept thinking, and the recent turns retain their thinking only when the request meets them.